**Launch-time configuration in Claude Desktop on third-party (3P)**

Claude Desktop on third-party (3P) applies its on-device configuration at launch. On-device configuration means settings held in an MDM profile, a Windows registry policy, the local configuration file, or a bootstrap server that the device points to. After an administrator or user changes any of these, the app should be quit fully and opened again so that the new values take effect.